**Q: What are the "4Ds" for, and where do they come from?**

The 4Ds is a framework that learners get from Claude Academy's AI Fluency for Students course. Its purpose is to support thoughtful AI interactions, and the course names four qualities that those interactions should have: effective, efficient, ethical and safe. The aim therefore covers both how well an interaction works and whether it is responsible.

The course lists the 4Ds framework as one of the things you have on completing it, alongside an approach to AI-augmented learning, an approach to AI-augmented career thinking and job seeking, and a personal AI policy that reflects your individual values.